**The primary stream carries run threads' tool calls**

The primary stream of a Claude Managed Agents (beta) session delivers tool calls and tool confirmations from the threads of a workflow run, an execution of an agent-written program that runs many agents. `session_thread_id` on the event names the thread. Answer with the event's `id` as `tool_use_id` or `custom_tool_use_id`. Give every tool result its own request, since refusing one event makes the server refuse the entire request. In Python:

```python
client.beta.sessions.events.send(
    session_id,
    events=[
        {
            "type": "user.custom_tool_result",
            "custom_tool_use_id": event.id,
            "content": [{"type": "text", "text": result}],
        },
    ],
)
```